**Timeouts and retries in Inference hooks**

Inference hooks, available only to Claude Enterprise organizations, let Anthropic send each governed request to an HTTPS service that the organization runs, called the AI security server, which answers with an allow or deny verdict. Each request body is a frame: a prompt frame, a tool call frame, or a file frame.

Anthropic waits a limited time for the verdict. The organization's administrator chooses a verdict timeout from 1 to 10,000ms, and the default is 5,000ms. That clock runs across the whole exchange, meaning the connection, the TLS handshake, the request, and the response. Prompt frames and tool call frames use this same value.

File frames are timed separately through **File verdict timeout (ms)**. Its range is also 1 to 10,000ms, but it defaults to 10,000ms. Time spent transmitting the frame counts against it, so a large file frame traveling over a slow link can run out of time.

Retry behavior is narrow. If the connection attempt fails, Anthropic waits 100ms and tries once more. No other situation triggers a retry, and an exchange in which the server has responded is final. The second attempt draws on the original timeout budget rather than starting a fresh one, and it repeats the `webhook-id` header and the signature of the first attempt.

An expired timeout is one kind of webhook failure. The others are a status other than 200 (a redirect included), a response body that is unparseable or oversized, and an endpoint that cannot be reached. None of these is read as a deny. The organization's failure handling setting decides whether the request or file is blocked or goes ahead uninspected.